Codes such as `marketplace_sync_manifest_not_found`, `marketplace_sync_plugin_missing_manifest` and `marketplace_sync_zipball_symlink_dangling` appear at different places in a plugin marketplace validation report. The first is a `manifest_error_code`. The second is the `error_code` of a `plugin_errors` entry, next to `name` and `error`. The third is an `error_code` paired with a `message` inside the `warnings` list of a `plugin_warnings` entry, which also has a `name`. Claude Enterprise organizations receive this report from the Plugins API's Validate Plugin Marketplace Repository endpoint.